**`mcp-review@anthropic.com`**

`mcp-review@anthropic.com` is the email address for escalations about a connector submission to Claude's Connectors Directory. It serves authors who have submitted a remote MCP server or an MCP App through the developer portal at claude.ai/directory/manage. Routine information is available without sending an email, since the portal displays the submission's status and any reviewer feedback.